**Mouse wheel moves too few lines in fullscreen rendering**

When each wheel notch scrolls fewer lines than you'd like, such as one line at a time, in Claude Code's fullscreen rendering, Claude Code is doing the scrolling, not your terminal. Increase the lines per notch by running `/scroll-speed` and saving the new value, or by setting the environment variable `CLAUDE_CODE_SCROLL_SPEED`. One exception applies: inside the JetBrains IDE terminal both options are ignored, since Claude Code uses separate scroll handling there.